**Question:** Hi! I'm the only infra person on call this week and need to rotate our MCP tunnel's CA (Claude Enterprise). Who else do I have to pull in, and what tools should I line up?

**Answer:** Bring in someone with the Owner or Primary Owner role, unless you hold it yourself. That person opens the tunnel's page from **Organization settings > Tunnels** in claude.ai (https://claude.ai/admin-settings/tunnels), looks at **Certificates** to see whether there's room for another certificate authority (CA), and creates a setup token under **Setup tokens** when the procedure uses one.

On your side, you need a terminal with OpenSSL 3 and access to each install of the tunnel. If you'll run `helm upgrade`, have the chart version and digest from your records, or a recovered digest.